**Telling whether a linked customer paid for a row of usage**

Usage with a positive list price and zero cost to the app's organization usually means one thing in Linked billing (Claude Platform OAuth, beta): the customer covered all of it. The pattern is a likely sign, not a guarantee. An app has to rely on it because payer can't be read from a dedicated field or filtered on. In the cost endpoint of the Usage and Cost Analytics API, the pattern is `amount` equal to 0 with `list_amount` greater than 0.